**`ant__` custom tools and new sessions**

A custom tool whose name starts with `ant__` blocks new sessions in Claude Managed Agents (beta). The session is refused with a 400 error if such a tool sits in any of three places: on the session's agent after any overrides, on an agent in the `predefined_agents` list of `subagents`, or on an agent in the `predefined_agents` list of `workflows`. Sessions that already exist aren't affected.